**It's our bucket, so can we tidy it up or store other files there?**

*I was hoping to reorganize the objects in our Enterprise Frontier Safeguards bucket and keep some application logs alongside them. We own it, after all.*

Please don't do either. Although the bucket for Enterprise Frontier Safeguards (EFS, in beta) sits in your cloud account, just one change is allowed: writing your team's response files. Even that applies only if the bucket receives Safety Cases, which are the cases that people at your organization review under EFS. Write nothing else to the bucket, so the application logs need a different home. Leave the remaining contents exactly as they are, which rules out the reorganization. If the bucket doesn't receive Safety Cases, your team has no permitted changes to make in it.